**Server name characters for the MCP connector**

MCP connector server names can stay as they are on Claude Opus 5.6 when they are short and contain nothing but ASCII letters, digits, hyphens, and underscores. Any name outside that description should be tested, because Claude Opus 5.6 returns a 400 error for some names that Claude Opus 5.5 accepts. If the API rejects one, give the server a new name.